# Questions and answers: coverage and state of Anthropic telemetry destinations

These answers concern `anthropic_beta_telemetry_destinations`, a data source in the public beta Anthropic Terraform provider that lists telemetry destinations, the endpoints registered to receive traces.

**When does a destination count as covering a workspace?**
The `workspace_ids` filter recognizes three cases. The destination's `workspaces.type` is `all`, or the workspace appears in its `include` list, or the workspace is absent from its `exclude` list.

**Why might a destination of type `all` be missing from filtered results?**
The ID passed in may not belong to any of the organization's workspaces. An ID like that matches no destination at all, including those of type `all`.

**Which attribute tells whether a destination is receiving deliveries?**
That is `state`, which nests two attributes, `enabled` and `disabled`.

**Can the data source say why a destination was turned off?**
Yes. `state.disabled.reason`, which is read-only, distinguishes a destination that a caller disabled from one that the API disabled, and in the second case it says why.

**Will Terraform turn a destination back on after the API disables it?**
No, because Terraform leaves `state` unchanged. The Console or the API can enable the destination again.

**What about replacing the destination?**
Running `terraform apply -replace` does end with an enabled destination when it works. The order of operations matters, though: the old destination is deleted before the new one is created, and if the API refuses the new one, export stops.